# Design note: labels in an MCP client's interface

Our client speaks Model Context Protocol (MCP) version 2026-07-28 and shows two things to people: a form for the arguments of a server's prompt, and a picker for the server's resources. This note fixes how each one is labeled.

**Argument form.** Each input corresponds to a `PromptArgument`. The label is its optional `title`, which is meant for end users and written to be understood without domain terminology. When `title` is absent, the label falls back to `name`. That field is intended for programmatic or logical use, although past specifications used it as the display name. The optional `description`, a human-readable account of the argument, appears as help text. The optional boolean `required` says whether the argument must be provided, so the form marks the input as mandatory when it is `true`.

**An exception to remember.** A shared labeling helper needs a branch for `Tool` objects. For a tool without `title`, `annotations.title` should take precedence over `name` when it is present.

**Resource picker.** Resources follow the same `title` and `name` rule. Consider this `resources/list` result:

```json
{
  "resultType": "complete",
  "resources": [{
    "uri": "file:///project/src/main.rs",
    "name": "main.rs",
    "title": "Rust Software Application Main File",
    "description": "Primary application entry point",
    "mimeType": "text/x-rust",
    "icons": [{
      "src": "https://example.com/rust-file-icon.png",
      "mimeType": "image/png",
      "sizes": ["48x48"]
    }]
  }],
  "nextCursor": "eyJwYWdlIjogM30=",
  "ttlMs": 600000,
  "cacheScope": "private"
}
```

The row reads "Rust Software Application Main File" and not `main.rs`. Because the optional `nextCursor` is present, the server may have more resources, and the picker says so. The cursor is an opaque token for the pagination position after the last result returned, so the interface neither displays nor interprets it.